A developer at an insurance brokerage has one token service for shared browsing, but two kinds of people will use it: visitors asking for help and staff giving it. She needs to know how a token says which side someone is on.

In a Zoom Cobrowse SDK JWT (JSON Web Token), the `role_type` field sets the participant's role. The value 1 means customer and 2 means agent. The Zoom plugin's get-started guide, in Anthropic's knowledge-work-plugins repository, shows it in the token payload:

```javascript
role_type: roleType,  // 1 = customer, 2 = agent
```

The value arrives as the third argument of the guide's server-side example function, `generateCobrowseToken(userId, userName, roleType)`. One function can therefore cover both groups: she passes 1 for a visitor and 2 for a staff member.